Context lifecycle management is one of two groups of Claude API features that cut tokens with no influence on an agent's answer. It deals with history that is no longer needed: context editing clears stale tool results, and automatic compaction stops long loops from carrying their whole history forward. The other group, input trimming, keeps unneeded content out of a request to begin with. Removing such tokens rarely costs output quality, although some of these levers failed to save money in Anthropic's measurements.